**Stopping for human approval between migration phases**

Because a migration's work queues live on disk, a Claude Code session can exit at the end of a phase and the work can resume at no cost. Anthropic's Claude Code Migration Kit relies on this when a prompt contains wording such as "no fan-out until I sign off" or "stop and show me." Claude then hands back its evidence and quits, without treating approval as implied, and starting the next phase is left to the human. The kit's CLAUDE.md names this standing rule "Sign-off gates end the workflow."